Nadia manages Windows laptops for an engineering consultancy, and her list of permitted folders uses entries written with `%USERPROFILE%`-style variables. An engineer tries to open a project on a Linux server and the Claude app won't start the session.

The list is `allowedWorkspaceFolders`, and in a Claude Desktop SSH remote session it is evaluated on the remote host, where Claude Code runs. Claude Desktop refuses to start a session in a directory outside every entry. On the host, `%VAR%` entries are ignored, so Nadia's variable-based paths allow nothing there. The `~` character does work, and on the host it means the SSH user's home. Nadia should add the folders that engineers work in on the server, for example `~/projects`. She should not list the home itself, because it holds SSH keys and shell startup files.